"Replaces" is the last field of the tool spec template in Anthropic's single-agent-loop-kit, found at `skill/templates/tool_spec.md`. It records what becomes unnecessary once the new tool exists:

```markdown
**Replaces:** which subagent tools or prompt rules this makes unnecessary.
```

Two kinds of thing can be listed there: tools belonging to subagents, and rules written in prompts. The kit is built for moving a router or orchestrator with specialist subagents toward a single agent loop.